**Can an earlier entry in a memory's history be changed on the Claude API?**

Changing a memory three times in a Claude API memory store (a beta feature) adds three entries to its history, because each change contributes one new entry. A later change therefore does not rewrite the entries already there. These entries are called memory versions, and once one exists, nothing but redaction can modify it. The beta endpoint for that operation is named Redact a Memory Version.